At the two top effort levels, `xhigh` and `max`, Claude Opus 5 does not allow thinking to be switched off, and the Claude API answers such a request with a 400 error. A developer who wants Claude Opus 5 to respond without thinking must keep `output_config.effort` at `low`, `medium` or `high` and send the `disabled` thinking type. The following Python pair is rejected on that model:

```python
thinking={"type": "disabled"},
output_config={"effort": "max"},  # 400 on Claude Opus 5
```